`organization_id` takes either the `org_...` tagged ID or the organization UUID on Compliance API requests to the Access Transparency transparency log (beta). A request always reads one organization's log. With an organization-level key the parameter may be left out, and when supplied it has to name that key's own organization. With a parent-organization-level key it is mandatory on every request and names one enrolled child organization, as in this curl call, where `$CHILD_ORG_ID` holds the child's ID:

```bash
curl --fail-with-body -sS \
  "https://api.anthropic.com/v1/compliance/transparency_log/checkpoint?organization_id=$CHILD_ORG_ID" \
  -H "x-api-key: $ANTHROPIC_COMPLIANCE_ACCESS_KEY" \
  -H "anthropic-version: 2026-10-21"
```